Deleting a channel's resource block is the second half of removing a Slack channel from Claude Tag with Terraform. An earlier `terraform apply` has to turn off protection and, in most cases, Claude; a restricted compliance configuration is the case where Claude's `enabled` setting isn't touched. After that, delete the block and run `terraform apply` once more, knowing that the removal can't be undone. The reason for the split is deletion protection on the `anthropic_beta_claude_tag_slack_channel` resource. The Claude Tag API is in beta and open to Claude Enterprise organizations alone.